`claude-opus-5-6`, used as the advisor model in the Claude API's beta advisor tool, returns its advice encrypted. With an executor model such as `claude-sonnet-5`, the `content` of the `advisor_tool_result` block is the `advisor_redacted_result` variant. Send the block back unchanged in the next request. The server then decrypts it and renders the advice into the executor's prompt. This round trip works identically whichever advisor model is configured.